**`fork_session()` in the Python Agent SDK**

`fork_session()` copies the transcript of an existing session into a new session. The copy can then head in another direction while the original session is left unchanged. This Python Agent SDK function is synchronous and returns a `ForkSessionResult`.

```python
def fork_session(
    session_id: str,
    directory: str | None = None,
    up_to_message_id: str | None = None,
    title: str | None = None,
) -> ForkSessionResult
```

Only `session_id`, the UUID of the session to fork, is required. When `directory` is omitted, all project directories are searched.